At a manufacturing company, Adaeze drafted a manifest for Claude in Word that gave only her proxy's address, `https://litellm.example.com/vertex_ai`, and the Vertex format. A colleague reviewing it asked how the add-in would know which project and region to call.

The draft is missing three things. When the Claude Office add-ins (Claude for M365) use `gateway_api_format: vertex`, a native pass-through to Google Cloud Vertex AI, `gateway_url` must include the API-version segment:

```
gateway_api_format: vertex
gateway_url: https://litellm.example.com/vertex_ai/v1
```

She must also set `gcp_project_id`, the Google Cloud project ID, and `gcp_region`, the Vertex AI region. Both are required because the add-in builds the request path itself, and that path begins with `/projects/{project}/locations/{region}/`.